**Two homes for system instructions in the Anthropic C# SDK**

A Claude API request written in C# can hold system instructions in two places. The first is the `System` property at the top level of `MessageCreateParams`. The second is an entry inside `Messages`, of type `SystemMessageParam`, which introduces an instruction once the conversation is under way.

Take a code review session. The opening request sets `System = "You are a code reviewer."`. One turn later the application wants type annotations from then on. It does not rewrite the system prompt; it extends the history and adds a message:

```csharp
messages.Add(new AssistantMessageParam { Content = first.Content.Select(b => new ContentBlockParam(b.Json)).ToList() });
messages.Add(new UserMessageParam { Content = "Now review the calling code." });
messages.Add(new SystemMessageParam { Content = "From now on, include type annotations." });

var second = await client.Messages.Create(new MessageCreateParams
{
    Model = "claude-opus-5-6", MaxTokens = 1024, System = "You are a code reviewer.", Messages = messages,
});
```

In this fragment, `messages` is a `List<MessageParam>` and `first` is the result of the opening request. The reply in `first` enters the history because `new ContentBlockParam(b.Json)` rebuilds each of its response blocks as a request block.

Three rules govern the second home. Position comes first: a user message must stand directly before the `SystemMessageParam`, and the system message either ends the list or has an assistant turn after it. Next is stability: `System` is left as it was, which is why the second request repeats "You are a code reviewer." word for word. Last is naming: on the SDK's beta path the type to use is `BetaSystemMessageParam`, which takes the place of `SystemMessageParam`.